Hamid is building a wall display for a warehouse operations room. It should show who is responsible for each system right now, and his first draft crashes on some rows.

The data comes from PagerDuty's `GET /oncalls`, which returns current on-call assignments. The pagerduty-api skill in Anthropic's claude-tag-plugins repository lists six fields in each result: `user`, `schedule`, `escalation_policy`, `escalation_level`, `start` and `end`. One detail is worth checking in Hamid's code: `schedule` may be null for direct user targets, meaning cases where an escalation policy names a person instead of a schedule. His display has to handle that empty value.

He can narrow the results with `user_ids[]`, `escalation_policy_ids[]`, `schedule_ids[]` and `since`/`until`. Adding `earliest` returns only the next on-call per policy.

```
GET /oncalls?escalation_policy_ids[]=<id>
```